**A 24-hour window to collect your Claude data**

Twenty-four hours is how long you have to use the link to your data copy after closing a personal Claude account, and a second attempt with the same link may fail. Watch your email once the account has closed, then save the file as soon as the message arrives. Anthropic sends this link to members of a Team or Enterprise organization who chose "Start fresh" under Settings > Account > Close your personal account and then selected "Download your data."